**Why the returned `model` differs from the one sent**

Code that compares a Claude Managed Agents request with its response may find that the string `"high"` has turned into an object, and that fields never sent now hold values. Both are normal for the agent create/update response. The effort level is reported like this even when a string was supplied:

```json
{"type": "high"}
```

The extra values are defaults applied to omitted `model` fields. Parsers should therefore read `effort` from these responses as an object.